# Questions after upgrading to Claude Code 2.1.283

These answers cover changes released in Claude Code 2.1.283 on September 25, 2026.

**The `/model` picker no longer shows "(1M context)" beside Opus. Did the context window shrink?**
No. The release removed that text from the picker's Opus row and from the Default model's name where Opus already has a 1M context window. Only the label changed.

**Can a skill be named `claude-ai` again?**
Yes. Version 2.1.282 had reserved the name, and 2.1.283 reverted the reservation. Skills, commands and workflows with that name load again, as do MCP servers' skills and prompts. A `Skill(claude-ai:*)` rule is treated as an ordinary prefix rule.

**May I pass a system prompt as text and as a file in one command?**
Yes. `--system-prompt` and `--append-system-prompt` were both changed to accept the text form and the `-file` form together. The file's text is placed first.

**Why does a new routine in cloud sessions suggest a time just after the hour?**
New routine schedules were changed to default to a few minutes past the hour. A note added with the change says that routines set exactly on the hour can start several minutes late.

**Can an admin narrow where Claude Tag searches in Slack?**
Yes. The release added a Claude Tag admin setting named "Channels Claude can search". It limits Claude's Slack search to public channels that Claude has been added to, and it can be set for an organization, a workspace or a channel.